A physiotherapy software vendor drafts visit summaries from patient records with Claude Platform on AWS. Now a second deployment is planned on Claude Models on Google Cloud (Anthropic managed), and the developer intends to paste the AWS checklist for handling those records into the new project unchanged.

The arrangement in question is HIPAA readiness, under which data can be retained with safeguards that protect protected health information (PHI). It is available on both platforms, so the second deployment is possible. Reusing the checklist is the mistake: Anthropic documents the requirements separately as "HIPAA readiness on Claude Platform on AWS" and "HIPAA readiness on Claude Models on Google Cloud (Anthropic managed)", and each deployment has to meet the set for its own platform.

Feature eligibility also matters. A feature that is not HIPAA eligible, such as the code execution tool, stays outside HIPAA readiness even if the request succeeds, so PHI must not go through it.